**Q: Does Schrödinger really get a 10x speedup on all its software work from Claude Code?**

Not on all of it. Schrödinger's claim carries two conditions. The company says that "for the projects where it fits best," Claude Code lets it turn ideas into working code in minutes instead of hours, and that this enables it to move "up to 10x faster in some cases." The 10x figure is therefore an upper bound reached in some cases, on well-suited projects, rather than an average across everything Schrödinger builds. The statement, which appears on Anthropic's Claude for Life Science Teams page, calls Claude Code "a powerful accelerator" for the company.